Sales at a fleet-maintenance reporting company wants to email every trucking customer tomorrow: "You can now pay for AI usage through your own Claude organization." The developer created the registration in the Claude Console this morning.

The email should wait. The product uses Linked billing, a beta feature, and a newly created OAuth app for it starts in testing. While it's in testing, the only people who can link it are those on the app's **Test users** list, so customers who aren't on that list couldn't link.

The developer can use this period for a pilot by having a few people on the **Test users** list try linking. Once the app is published and live, the restriction to test users ends and the announcement can go out.